**A 400 response or an overwritten change when editing a Claude Tag Bundle**

A 400 response to an edit of a Claude Tag Bundle can mean that the Bundle is one of those managed in claude.ai, for which the beta organization API refuses updates. An edit that was overwritten has a different explanation: of two updates, the one that comes later takes effect. Both behaviors apply to changes of a Bundle's name, description or instructions, its Plugins and its GitHub repositories, which are made with Update Bundle, Update Bundle Plugins and Update Bundle Repositories respectively.